**Q: New to all this. For my essay project I'd love a partner who pushes back on my arguments rather than cheering me on. Is that something you can even ask Claude for?**

You can, and the AI Fluency Framework calls it Performance Description. As taught in Claude Academy's "AI Fluency: Framework Foundations" course, it means specifying the kind of collaborative behavior you want from Claude during a project.

The course offers three contrasts to consider:

- concise or detailed
- challenging or supportive
- focused on ideas or on analysis

For your essay, you might tell Claude to be challenging, keep its comments concise, and focus on analyzing your reasoning. Performance Description covers how Claude engages with you. It is separate from Product Description (the output) and Process Description (the approach to the task).